**Q: When Workday releases a new agent, we'll need a separate Claude connector for it, won't we?**

No. The Claude marketplace listing for Sana from Workday says that as Workday adds agents, admins can make them available in Claude through the connector already in place. Sana from Workday is that connector: it links Claude to Sana and lets Sana and other enabled agents use permitted Workday information and complete supported actions. The step of making a newly added agent available belongs to admins, and the listing notes that available capabilities depend on the organization's entitlements and configuration.